Workload Identity Federation authenticates workloads to the Claude API with short-lived identity tokens, and it works with these cloud identity sources:

- **AWS:** STS web identity tokens, or EKS projected service-account tokens.
- **Google Cloud:** Google-signed identity tokens from the metadata server.
- **Microsoft Entra ID:** Managed Identity through the Azure Instance Metadata Service (IMDS), and Entra Workload ID on AKS.